The runbook for a customs-paperwork agent needs exact clicks, plus a rollback step, for ending the arrangement in which the company's service account can charge any importer without that importer's credential.

That arrangement is operator-only authentication, the default in Linked billing, which belongs to Claude Platform OAuth, a Beta Service. To end it in the Claude Console:

1. Open the app's **Client authentication** tab.
2. Find the operator service account, turn on **Disable operator-only tokenless authentication**, and confirm in the dialog box.

In the API, this setting is named `disable_operator_only_auth`. Rollback is the same control in reverse: turning the setting off restores the default.

The runbook should open with two manual checks, because the Console doesn't make them: a refresh token is stored for every linked customer, and requests using their access tokens work.